A managing partner at a small litigation firm heard that the AI tool her associates use had added something for lawyers, and she wanted to know what exactly had changed before the next partners' meeting.

Anthropic announced the change in the Claude changelog under the headline "Claude now connects to legal software with 20+ connectors and 12 plugins." It has two parts. The first is a set of more than 20 new MCP connectors, which link Claude to the software legal teams already rely on. The second is a set of 12 practice-area plugins, which package the tasks lawyers run most. For her meeting, the partner can report both numbers: over 20 connectors reaching the legal software stack, and 12 plugins built on top of them.